The backend of a podcast-hosting service lives entirely on AWS. An engineer there is adding episode summaries generated from transcripts, and she would like to reach Claude through an AWS offering. She assumes there is just one such route and is about to write that into her design document.

There are three. The Messages API, Anthropic's interface for sending prompts directly to a Claude model, is available through Amazon Bedrock, through Amazon Bedrock (bedrock-runtime), and through Claude Platform on AWS. Each of the three lists the API as "Available" for all models, with stable status.

Her summary feature is a direct request with a transcript going in and text coming out, which the Messages API handles. The design document should name all three AWS offerings as candidates, since Messages API support rules none of them out.